**`ListToolsRequestSchema` and `CallToolRequestSchema` in a Claude Code channel**

`ListToolsRequestSchema` and `CallToolRequestSchema` are the two imports used to register a reply tool, the MCP tool that lets Claude send messages back over a Claude Code channel (an MCP server that pushes events into a session; research preview). Both come from `@modelcontextprotocol/sdk/types.js`, and the import line belongs at the top of the file with the other imports. Each schema is passed to its own `mcp.setRequestHandler(...)` call. Those two handlers go after the `Server` constructor and before `mcp.connect()`.

```ts
// TypeScript, top of the server file
import { ListToolsRequestSchema, CallToolRequestSchema } from '@modelcontextprotocol/sdk/types.js'
```